On Claude Platform on AWS, the Admin API consists of only five endpoint groups: workspaces, external keys for customer-managed encryption keys, telemetry destinations, compliance settings, and the Usage and Cost Analytics API, which is in beta. Anything outside those five is unavailable on that platform, including the endpoints for organization members, invites and API keys.